**Why the first message must precede the Managed Agents tool loop**

Replaying a Claude Managed Agents history can pass through several completed turns, so the Python reference loop (Python 3.11+, `anthropic` 2.19.0+) reopens the turn whenever it meets `user.message`, `user.define_outcome` or `session.status_running`. If the last turn is already over, the loop ends immediately, so send the `user.message` before starting it. Pending tool calls are discarded when a turn finishes and on `session.status_terminated` or `session.deleted`. The only event that finishes a turn is `session.status_idle`, provided its stop reason isn't `requires_action`.

```python
done = event.stop_reason.type != "requires_action"
```